Finding no password field for an internal service, Lucía considers a workaround: typing the service's secret into a custom request header in her company's Claude Desktop settings, so every employee's app sends it automatically.

She should not do that. In the Enterprise Admin Console, Anthropic stores the Claude Desktop configuration that administrators save, both organization-wide and per group, and delivers it to users' apps. That configuration includes each request header value that is saved, so a secret placed in a header would be stored by Anthropic along with everything else.

The missing field is deliberate in scope: the configuration has no field meant for a credential other than a Google Desktop-app OAuth client secret. Lucía should keep secrets out of request headers and keep the service's credential on users' devices.